For a narrated fairy-tale retelling, a kids story, an explainer, or a documentary that runs across several scenes as a finished piece, the Krea plugin for Claude provides the faceless-video skill. Educational stories, myth retellings, and narrated picture stories are also in its range. A request for just one clip falls outside it: the skill's description says not to use faceless-video for that.